**Comparing the tool groups in nCino Mortgage LO MCP**

Loan officers use nCino Mortgage LO MCP, a Claude marketplace plugin, to work their nCino Mortgage pipeline from inside Claude. Its listing names 22 tools, all prefixed `ncino_mortgage_`. Four record types share the same four verbs.

| Record | Create | Get | List | Update |
|---|---|---|---|---|
| Loan | `ncino_mortgage_create_loan` | `ncino_mortgage_get_loan` | `ncino_mortgage_list_loans` | `ncino_mortgage_update_loan` |
| Loan application | `ncino_mortgage_create_loan_application` | `ncino_mortgage_get_loan_application` | `ncino_mortgage_list_loan_applications` | `ncino_mortgage_update_loan_application` |
| Borrower | `ncino_mortgage_create_loan_borrower` | `ncino_mortgage_get_loan_borrower` | `ncino_mortgage_list_loan_borrowers` | `ncino_mortgage_update_loan_borrower` |
| Partner | `ncino_mortgage_create_partner` | `ncino_mortgage_get_partner` | `ncino_mortgage_list_partners` | `ncino_mortgage_update_partner` |

The table accounts for 16 tools. The groups differ in what they add beyond it.

Loans and loan applications add nothing, so each has exactly four tools. Borrowers have a fifth, `ncino_mortgage_send_borrower_welcome_email`. Partners form the largest group, with seven tools, because they also have `ncino_mortgage_enable_partner`, `ncino_mortgage_disable_partner` and `ncino_mortgage_send_partner_invite`. Partners are the only record type with enable and disable tools, and borrowers and partners are the only types with a send tool.

Two tools fall outside the create, get, list and update pattern altogether. Both carry the abbreviation AUS in their names: `ncino_mortgage_run_aus` and `ncino_mortgage_fetch_aus_history`. They are the only tools that use the verbs "run" and "fetch".

One naming detail is easy to miss. Four borrower tools use `loan_borrower` or `loan_borrowers`, while the welcome email tool uses `borrower` without `loan` before it.